**Plugins from a zip file or from a local command**

A Claude Code marketplace can deliver a plugin without git or npm. If the plugin is a zip file served over HTTPS, its `marketplace.json` entry uses the `archive` plugin source, whose fields are `url` and `sha256`. If the plugin's directory is the output of a command that Claude Code runs on the user's machine, the entry uses the `command` plugin source, whose fields are `command`, `timeout`, and `mode`.